"When in doubt, leave it gray" is the tie-breaker for a deal flow slide that has to look right printed in black and white, logos and links excepted. Under these strictly enforced rules, full color belongs to company logos alone. Text may leave the monochrome range only for semantic red or green and for Capital IQ deal links, which are set in muted blue `2B5797`. Coloring a background, accent bar, decorative shape or section divider is forbidden. These rules come from funding-digest, a PowerPoint-generating skill in the partner-built S&P Global plugin in Anthropic's anthropics/financial-services repository.